Anthropic's Sales plugin offers four skills for researching accounts and reaching out. `account-research` covers a company or contact with an overview, recent news, likely priorities and fit against the ICP (ideal customer profile). `account-context` produces one brief on an account from CRM data, email, docs, transcripts and team chat. `stakeholder-map` maps the people in a deal: roles, influence, sentiment, who's missing and the best way in. `draft-outreach` drafts a personalized email or multi-touch sequence, and adds the contact to a sequence when asked.